A cloud administrator at a publishing house has been told to "get the Azure side ready" so that developers can run Claude from the command line. Her subscription has nothing Claude-related in it yet.

What Claude Code needs from her is a provisioned Microsoft Foundry resource. She opens the Microsoft Foundry portal at https://ai.azure.com/, creates a new resource and writes down its name. Then she creates deployments for Claude Opus, Claude Sonnet and Claude Haiku, choosing a hosting option for each and recording the deployment name she gives it.

Both kinds of name are used later. The resource name goes into `ANTHROPIC_FOUNDRY_RESOURCE`. The deployment names become Claude Code's model variables: the Opus deployment's name, for example, is the value of `ANTHROPIC_DEFAULT_OPUS_MODEL`. She hands the developers the resource name and all three deployment names together.